**Q: A colleague said to set `drop_block` for our multi-turn MCP connector app. What gets dropped, and when is that the right setting?**

Your colleague means `thinking.block_binding.prefix_mismatch_behavior` set to `"drop_block"`. It discards the thinking blocks affected when a remote MCP server's tools change during a conversation. Claude Opus 5.6, Claude Sonnet 5.6, Claude Fable 5.2 and Claude Mythos 5.2 count such a change as a history edit, so the next request can return a 400.

The setting is for platforms other than the Claude API and Claude Models on Google Cloud (Anthropic managed). Those two offer beta `mcp-client-2026-09-15`, which pins the tool list instead. The `"drop_block"` setting requires beta `thinking-binding-controls-2026-08-01` and works only where your platform offers that beta, so confirm this first.